**Q: How does Anthropic's legal plugin say to handle a data subject request when it first comes in?**

A: The compliance-check skill in Anthropic's Legal Productivity Plugin (`legal/skills/compliance-check/SKILL.md` in the anthropics/knowledge-work-plugins GitHub repository) sets out a four-step intake for data subject requests, meaning requests from individuals about their personal data. First, identify the request type, such as access or erasure. Second, identify which regulation or regulations apply. Third, verify that the requester is who they claim to be. Fourth, log the request. The skill states that it assists with legal workflows but does not provide legal advice, and that its compliance assessments should be reviewed by qualified legal professionals.